**Troubleshooting entry: `AADSTS9010010` when a Claude connector signs in through Microsoft Entra ID**

**Symptom.** Someone adds your MCP server as a connector in Claude, on claude.ai or in the desktop app, and sees "Authorization with the MCP server failed". Your authorization server is Microsoft Entra ID, and the token request fails with `AADSTS9010010`. The same failure is sometimes surfaced as `invalid_target`.

**Cause.** Entra is refusing the OAuth `resource` parameter, the value that names the API a token is requested for. Claude fills `resource` with the full URL of your MCP server, path included. Entra issues a token when it finds that value among the Application ID URIs of the app registration that represents your protected API. These appear under **Expose an API > Application ID URI** and as `identifierUris` in the manifest. An app that has only the default `api://{client-id}` URI has no entry that matches the URL Claude sends.

**Fix.** In the Microsoft Entra admin center, open the app registration for the protected API. If your OAuth client and your API are registered separately, choose the API registration and not the client one. Under **Expose an API**, add the MCP server URL as an additional Application ID URI. The match must be exact: for a server at `https://your-server.example.com/mcp`, keep the `/mcp` path and add no trailing slash.

Check the domain before adding the URL. Entra by default rejects a URL on a domain your tenant hasn't verified while the app registration issues v1.0 access tokens, so that case needs an extra step first.

**Exception.** When an organization runs Claude Desktop on third-party inference, an administrator can omit the `resource` parameter instead of registering the URL in Entra.